**Q: Surely once our Slack connection is live, everything we own gets a Claude Tag API ID automatically?**

No. Claude Tag treats ownership and setup as two separate things.

Ownership comes from the connection. An organization owner connects a Slack workspace in claude.ai, and your organization owns that workspace and its channels for as long as the connection is active.

Setup means that Claude Tag holds a settings record for the specific channel or workspace. Only that record gives it an ID in the Claude Tag API and a place in the API's lists.

So a channel can belong to you and still have no ID and be absent from List Slack Channels, because it was never set up. The API is a beta, available to Claude Enterprise organizations only.